**Three skills of the NightVision plugin compared**

NightVision is described in its Claude marketplace listing as a white-box-assisted platform for DAST (Dynamic Application Security Testing) and API Discovery, built to find exploitable vulnerabilities in web applications and REST APIs. Three of its plugin's skills prepare something for later use, and they differ in what they produce and what they support.

| Skill | What it yields | What it supports |
|---|---|---|
| Scan Configuration | A DAST scan setup | Authentication by Playwright, headers or cookies |
| API Discovery | OpenAPI specifications | Python, Java, JavaScript, C#, Go and Ruby frameworks |
| CI/CD Integration | Pipeline configurations | GitHub Actions, GitLab CI, Azure DevOps, Jenkins, BitBucket and JFrog |

Scan Configuration deals with the scan itself. Besides authentication, it helps with creating targets, managing projects, recording HTTP traffic for complex workflows and defining scope exclusions.

API Discovery starts from a different input, the source code. It derives its specifications by static analysis, so the application does not have to be running. Its second function is comparison: by diffing specs, it can detect breaking API changes.

CI/CD Integration addresses the pipeline. It generates the configuration for one of the six systems in the table, which is how NightVision scanning is added to a pipeline such as one on GitHub Actions or Jenkins.